Three departments at an online furniture retailer share one Claude API key pasted into a wiki. Nobody can say which department spent what, and everyone has identical access.

Giving each department its own workspace on Claude Platform addresses both cost allocation and access control. A workspace is a division of an organization with its own members, keys and limits, while billing stays central. Engineering can receive developer access, data science can hold API keys of its own, and support can get limited access for customer tools.

When the retailer cares more about products than departments, it can instead create a workspace for each project, such as a room-planner assistant, and track that project's usage and costs separately.

The team arrangement depends on workspace roles and API keys, which work differently on Claude Models on Google Cloud (Anthropic managed) and Claude Platform on AWS.